The `running` status in Claude Managed Agents (beta) does not rule out a pending tool call. With workflow runs open, or in a session with async tools, a tool call can wait for your answer while the session stays `running`. Answer each call when its event arrives. If you use async tools, the scheduled check that lists your sessions should examine `running` sessions for waiting calls in addition to the idle ones.